**`S3Upload` never matches my `"s3_upload"` check**

*My dispatcher compares `toolUseBlock.name()` with `"s3_upload"` and falls through every time. What name does the Anthropic Java SDK send?*

It sends `s3upload`. By default, the SDK takes the simple name of the tool class and converts it to snake case, and it adds no underscore before an uppercase letter that follows a digit. For comparison, `GetWeather` becomes `get_weather`. To pick the name yourself, annotate the class with `@JsonTypeName`. The SDK uses that value as written.

```java
@JsonTypeName("s3_upload")
static class S3Upload {
    public String key;
}
```

After you add the class through `addTool(S3Upload.class)` on the beta `MessageCreateParams` builder, Claude's tool calls carry the name `s3_upload`, and `name()` on the `BetaToolUseBlock` returns it.